**How to Handle Subsession and Whiteboard Events in the Zoom Video SDK for Web**

These steps follow the events reference that ships with the Zoom plugin for Claude, and `client` stands for the Zoom Video SDK for Web client on which listeners are registered.

**Step 1: Catch the invitation.** Register `subsession-invite-to-join`, which fires when the user is invited to join a subsession. The payload identifies the subsession with two strings, `subsessionId` and `subsessionName`.

```typescript
client.on('subsession-invite-to-join', (payload: {
  subsessionId: string;
  subsessionName: string;
}) => {});
```

**Step 2: Receive broadcasts and follow the state.** A received broadcast message triggers `subsession-broadcast-message`, and the text is in the `message` string. A change in subsession state triggers `subsession-state-change`, which carries a `status` field of type `SubsessionStatus`.

```typescript
client.on('subsession-broadcast-message', (payload: {
  message: string;
}) => {});

client.on('subsession-state-change', (payload: {
  status: SubsessionStatus;
}) => {});
```

**Step 3: Add the two whiteboard listeners.** Use `whiteboard-status-change` to learn that the whiteboard status has changed, and expect a `WhiteboardStatus` value as the handler's argument. Use `peer-whiteboard-state-change` to learn that a peer's whiteboard state has changed. Its payload has an `action` of either `'Start'` or `'Stop'` and a numeric `userId`.

```typescript
client.on('whiteboard-status-change', (status: WhiteboardStatus) => {});

client.on('peer-whiteboard-state-change', (payload: {
  action: 'Start' | 'Stop';
  userId: number;
}) => {});
```

Watch the difference between the two status handlers when writing them. The subsession status sits inside an object as `payload.status`, whereas the whiteboard status is the argument itself.